**Q: I've inherited an Amazon Redshift cluster and have mostly worked on other databases. What should I tune, and how do I roll several rows up into one comma-separated string?**

The sql-queries skill in Anthropic's knowledge-work-plugins Data Analyst plugin gives six Redshift performance tips. Design distribution keys (DISTKEY) so that joins are collocated, and use sort keys (SORTKEY) on frequently filtered columns. Check query plans with `EXPLAIN`, and avoid cross-node data movement by watching for DS_BCAST and DS_DIST. Run `ANALYZE` and `VACUUM` regularly. Use late-binding views for schema flexibility. For the comma-separated string, the skill shows `LISTAGG`, with the ordering set in a `WITHIN GROUP` clause:

```sql
LISTAGG(column, ', ') WITHIN GROUP (ORDER BY column)
```